File checks in Inference hooks, a Claude Enterprise beta, leave large files unexamined. When a covered claude.ai upload exceeds the organization's size limit, Anthropic sends no file frame (the request describing the file) to the AI security server and, by default, refuses the file. Three situations lift that refusal: shadow mode, an upload outside the rollout percentage, and the **Allow with no check** option.